Up to 10 seconds is the time that Claude Code 2.1.319 allows a certain kind of hook to complete in one specific case: a new message has interrupted the turn, and a tool call finishes only afterwards. The release changed Claude Code so that such late-finishing tool calls get their hooks run, and the hooks involved are PostToolUse hooks.